`fromEnvironment()` is the static method that builds `Vertex\Client` (Google Vertex AI) and `Foundry\Client` (Microsoft Foundry) in the Anthropic PHP SDK. Both classes keep their constructors private, which rules out `new`. The other two clients work the ordinary way: `Anthropic\Client` and the Amazon Bedrock `MantleClient` are instantiated with `new`.

```php
use Anthropic\Client;
use Anthropic\Bedrock\MantleClient;
use Anthropic\Vertex;
use Anthropic\Foundry;

$direct  = new Client();
$bedrock = new MantleClient(awsRegion: 'us-east-1');
$vertex  = Vertex\Client::fromEnvironment(region: 'global', projectId: 'my-project-id');
$foundry = Foundry\Client::fromEnvironment(
    baseUrl: 'https://<resource>.services.ai.azure.com/anthropic/v1',
);
```